In a large monorepo built with Bazel 7, Ingrid notices a new pattern. She builds, Claude builds next, she builds again, and each handoff triggers a rebuild although little has changed.

The likely cause is a change in Claude Code 2.1.347 (December 14, 2026). That release added a check on macOS, Linux and WSL that refuses to `rm` your home folder, the whole disk or a top-level system folder, and it changed Claude's `PATH` for that check. Bazel 8 or earlier may then rebuild as you and Claude take turns.

To stop it, Ingrid sets both of these options in Bazel's config, replacing the placeholder with her own `PATH` value:

```
--action_env=PATH=<your PATH>
--host_action_env=PATH=<your PATH>
```

The advice is for Bazel 8 or earlier, and it is needed only if the rebuilds actually appear.